**Q: My agent loop saves thinking blocks from the first response only, because Claude does all its thinking up front, right?**

Not on Claude Sonnet 5.5. With adaptive thinking (`thinking={"type": "adaptive"}`), the model may think before its first tool request and may think again after a tool result or between tool calls. This is called interleaved thinking, and it needs no beta header. It is not guaranteed either: a given turn may or may not contain thinking.

Your Claude API code should therefore handle thinking blocks in any assistant turn and pass every earlier block back unchanged. In the Python SDK, append the whole response each time:

```python
messages.append({"role": "assistant", "content": response.content})
```

In a Claude Cookbook weather example, the response after the tool result held one thinking block and one text block.